The maintainer of a bus-timetable chatbot has set aside a full week to rework networking code, having read that the Claude client library swapped its HTTP package. The bot's client setup looks like this:

```python
from anthropic import Anthropic

client = Anthropic(timeout=30.0, max_retries=3)
```

That setup needs no edit. In the upgrade of the `anthropic` Python SDK from 0.x to 1.x, the HTTP layer changes from `httpx` to its fork `httpx2`, and the change matters only where an `httpx` object crosses the SDK boundary. Crossing means the object is either passed to the SDK, like an `httpx.Timeout` or a client given as `http_client=`, or received from it, like `APIStatusError.response`. Plain values such as `timeout=30.0` and `max_retries=3` are not `httpx` objects. The chatbot's separate `httpx` calls to the transit agency's feed never touch the SDK, so they stay too.